Firmware engineers at a drone maker are sketching an agent for their repository. The whiteboard lists `create_pr`, `review_pr` and `merge_pr`, with room left for more.

For custom tools in Claude Managed Agents (beta, header `managed-agents-2026-04-01`), which are operations that the team's own code executes, the recommendation is to fold such related operations into one tool with an `action` parameter:

```json
{
  "type": "custom",
  "name": "pull_request",
  "description": "Creates, reviews or merges a firmware pull request. Use it for pull request work only. The action parameter selects the operation.",
  "input_schema": {
    "type": "object",
    "properties": {
      "action": {"type": "string", "description": "create, review or merge"}
    },
    "required": ["action"]
  }
}
```

Fewer, more capable tools give Claude a surface that is easier to navigate and reduce ambiguity about which tool to pick. The team's handler reads `action` and runs the matching operation.